An interior designer who keeps her accounts in Xero wants a quick view of her bank balance, her revenue this month and the clients who owe her money. Her assistant notices a Xero tool that seems to bundle contacts with amounts owed and asks whether Claude should use it.

It should not. The business-pulse skill in Anthropic's Small Business plugin says that `get_contacts_and_receivables` is deprecated in the Xero server and must not be called. The skill maps Xero to three other tools. `get_cash_position` gives the cash or bank balance and plays the same role as the QuickBooks cash read. `get_profit_and_loss` gives month-to-date revenue and the profit-and-loss trend, current month versus prior. `get_aged_receivables` covers receivables, AR (accounts receivable) aging and overdue invoices, reported with the customer's name, the amount and the days overdue.